Because bundlers rename classes, a header, log or error in the Anthropic SDK for TypeScript should not use the `constructor.name` of an SDK class. Separately, code under `packages/*/src/` or `src/` is expected to deal with a key that is missing from a map, and not to put a non-null `!` on `Map.get()`. Reviewers report both patterns as Important, as directed by REVIEW.md in the anthropic-sdk-typescript repository.